**Incident postmortems with Claude Cowork and the Engineering plugin**

A postmortem is the written account that an engineering team produces after an incident: what happened, why it happened, and what will be done about it. Claude Academy offers a use case called "Draft the incident postmortem" that does this work in Claude Cowork. It is aimed at engineering teams, is listed as taking about 10 minutes, and turns an incident channel into three things: a timeline, a root cause, and action items.

The suggested starting point is the Engineering plugin, which comes with skills for incident and operations work. It is built to streamline engineering workflows, covering standups, code review, architecture decisions, incident response, and technical documentation. It works with a team's existing tools or standalone.

Two of its skills show the range:

- `/incident-response` runs an incident response workflow in three parts: triage, communicate, and write the postmortem. It is already structured to walk an incident channel and reconstruct a timeline, which is why it suits postmortem drafting.
- `/standup` generates a standup update from recent activity.

The plugin is not a requirement for the postmortem. In an organization where an admin manages plugins, the Engineering plugin may not be available yet. In that case the engineer skips the plugin step, and a written prompt asking Claude for the timeline, impact summary, root cause, and action items works without it.